A data analyst named Tomás wants to ask Claude in Slack about last quarter's sales, but the company's data warehouse only accepts connections from a short list of known office and server addresses. Claude's requests aren't on that list.

His company uses Claude Tag with sessions in an Anthropic-hosted environment. In that setup, any connected service that restricts access by source IP needs Anthropic's outbound IP addresses added to its allowlist. The rule covers a data warehouse like this one, an internal API, or a GitHub organization with an IP allow list. Tomás asks the team that manages the warehouse's allowlist to make the change. They take the addresses from Anthropic's list of outbound IP addresses and check that list at the moment they create the rule.